**Decision guide: could your Claude-based product offer EFS ZDR at the December 2026 beta launch?**

EFS ZDR is Anthropic's shorthand for zero data retention (ZDR) offered together with Enterprise Frontier Safeguards (EFS). A company building on Claude can work through four questions, each answered from what Anthropic stated on December 17, 2026.

1. **Does the offering match what you want to provide?** With EFS ZDR, your eligible customers can reach Anthropic's most capable models inside your products. They get ZDR, and the offering includes automated safety monitoring meant to help detect sophisticated misuse.

2. **Which platform does your product use?** The EFS beta covered the Claude Platform, Claude Platform on AWS, Amazon Bedrock, and Claude on Google Cloud. A product built on Microsoft Foundry fell outside the beta on that date, because Anthropic listed Foundry support as coming soon.

3. **Is your company eligible?** Anthropic said that companies eligible to offer EFS ZDR would be notified, and that the notice would include instructions on how to get started. Eligibility appears at two levels: the company must be eligible to offer it, and the customers who receive it must be eligible as well.

4. **Where is the setup explained?** For learning how to set it up, Anthropic directed companies to the developer docs.

As an example, a company whose product runs on Amazon Bedrock was on a supported platform at launch. If eligible, it would be notified with starting instructions and would turn to the developer docs for setup.